**Q: How noisy is Claude during an investigation? I really don't want forty pings across three threads.**

A: The claude-tag-oncall plugin for @Claude Tag keeps everything in one Slack thread: the one Claude was asked in or, in a monitoring channel (a team's standing alerts channel), the thread of the alert or of the message that reported it. One status message is edited in place as steps complete. New replies are reserved for major developments, findings, questions and blockers, with at most an hourly heartbeat while work continues. The one exception is a cadence of sitreps (incident status reports) that a person asked for. A scheduled run with nothing new posts a one-line "no change since Sitrep N" so the promised update still arrives.